**Curious operator:** Why would I need two terminals to bring back the old self-hosted Claude Managed Agents server on Kubernetes?

**Answer:** One deploys while the other reads the migration log. In the second terminal, from the old archive's top directory, run:

```bash
helm upgrade cma-server kubernetes/server/chart --namespace cma-server -f cma-server-values.yaml --wait
```

While Helm waits, use the first terminal, where `$server` holds the server Deployment's name:

```bash
kubectl -n cma-server logs job/$server-migrate
```

Reading the log during the wait matters because a failed migration's log disappears. One exception applies if you use autoscaling: this usual `helm upgrade` doesn't start the servers that you stopped, and autoscaled servers have their own two-step start procedure.